**Validate tool calls** is the Inference hooks setting that makes Anthropic send tool call frames to an organization's AI security server, the HTTPS service that returns allow or deny verdicts. With the setting on, a model response that contains tool calls produces a frame with `"type": "tool_call"`, delivered before any of those calls runs. Anthropic waits for the server to respond or for the verdict timeout to elapse. Inference hooks are limited to Claude Enterprise organizations.